**Where the `CLAUDE_CODE_DISABLE_SHIP` entry goes**

The `env` entry for `CLAUDE_CODE_DISABLE_SHIP`, which turns off the built-in `/ship` and `/steward` in Claude Code v2.1.331 or later, has two possible homes. One is your user settings file. The other is a project's `.claude/settings.json`, where it applies to everyone who starts sessions in that project's top folder. Restart Claude Code after adding it.

```json
{
  "env": {
    "CLAUDE_CODE_DISABLE_SHIP": "1"
  }
}
```